**Troubleshooting: a 400 error after setting `temperature`, `top_p` or `top_k`**

*Symptom:* A Claude API Messages request returns a 400 error and includes at least one sampling parameter.

*Check 1: the API version.* Version `2026-10-21` accepts none of the three parameters on any model. Remove `temperature`, `top_p` and `top_k`. The remaining checks apply to version `2023-06-01`.

*Check 2: the model and thinking state.* Compare each value with the accepted ones, since anything else returns a 400 error.

| Models | `temperature` | `top_p` | `top_k` |
| --- | --- | --- | --- |
| Claude 4.7 and later, Claude Mythos Preview | Only 1 | Only 0.99 | Not accepted |
| Claude Opus 4.6, Sonnet 4.6, Opus 4.5, Haiku 4.5, thinking on | Only 1 | 0.95–1 | Not accepted |
| Those same four models, thinking off | 0–1 | 0–1 | 0 or more |

If the error began when you turned on thinking for Claude Sonnet 4.6, a `temperature` below 1, a `top_p` under 0.95 or any `top_k` explains it.

*Check 3: a `top_p` of 1.* The field's description allows 0.99 or more, yet Claude 4.7 and later models reject 1. Send exactly 0.99 or leave the field out.

*Check 4: both fields at once.* Sending `temperature` and `top_p` in one request fails on every model in the table, even when both hold default values. This fragment is rejected although each value is valid alone:

```json
{"model": "claude-opus-4-7", "temperature": 1, "top_p": 0.99}
```

Keep one of the two. `top_k` doesn't have this conflict: on the four models that accept it with thinking off, it can accompany either `temperature` or `top_p`.